Verifying the legal authorities cited in a document is something a user can do in Claude by providing the document to be checked. The capability appears under the heading "Check citations" in the Claude marketplace listing for the Clio plugin, alongside legal research, docket analysis, drafting and large-scale document review.